**Which Zoom Whiteboard MCP tools need a schema check**

Six Zoom Whiteboard MCP tools carry a warning to validate the request schema, the expected input shape, before use:

```
create_a_whiteboard_for_brainstorming
create_a_whiteboard
create_a_whiteboard_by_script
update_a_whiteboard_metadata
create_a_whiteboard_for_meeting_summary
create_a_whiteboard_for_strategy_analysis
```

All six are marked as available on the Whiteboard MCP surface, and together they are every tool except `list_whiteboards` and `get_a_whiteboard`. The warning comes from the Whiteboard MCP tools reference of the partner-built Zoom plugin for Claude, in Anthropic's knowledge-work-plugins repository.